**Workload Identity Federation in an MCP tunnel deployment**

Workload Identity Federation is the mechanism behind programmatic access, the recommended method by which a tunnel stack (the tunnel software in your network) authenticates to the Tunnels API. For MCP tunnels on Claude Platform (research preview), it lets the stack mint short-lived API tokens from your identity provider, fetch the tunnel token, and generate and register a CA certificate automatically. Setup takes three things: permission to manage federation rules, a registered OIDC issuer, and a federation rule scoped to `workspace:manage_tunnels`.